**Three planned investments toward verifiable modernization**

Deterministic validation through decision-making, automated quality measurement against golden datasets, and a self-improving harness (the orchestration layer around Claude Code, intended to get better over time) are the three areas in which LG CNS said it plans to invest. The stated goal is to make its enterprise system modernization a rigorous, verifiable discipline. These are plans reported in Anthropic's customer case study, and they concern the company's Claude Code-powered turn-key software development service, LG CNS Build Factory.